Three pieces of information go into a profile edit in `ant`, the Claude API command-line tool: which setting, what value, and which named profile. To record workspace `wrkspc_01...` on the profile `other-ws`, a developer types `ant profile set workspace_id wrkspc_01... --profile other-ws`. That particular edit leaves any previously issued token on its old workspace until the next `ant auth login` under the profile. Generalized, the pattern reads `ant profile set <key> <value> --profile <name>`.